**Q: I assumed that archiving a Remote Control session ends it. Does it stop running on my machine?**

Don't count on that. Claude Code 2.1.334 (December 1, 2026) changed Remote Control so that archiving a working, connected session from its menu asks you first, and the question says that the session may keep running on your computer. Archiving is therefore not a dependable way to halt work in progress. The question was added for a specific case: the session is working, it is connected, and you archive it from its menu. If you confirm the archive and need the work to end, check the session on your computer afterward.